Whenever Elena tweaks a line in her Claude Code settings, she quits the program and launches it again, interrupting whatever she was doing on her research code. A colleague taught her the routine in the summer of 2025 and she has followed it ever since.

The restart became unnecessary with Claude Code 1.0.90, released on August 25, 2025. That version made settings file changes take effect immediately, with no restart required. Elena can edit a settings file such as `.claude/settings.json`, save it, and carry on in the session she already has open.

If she is unsure whether her installation includes the change, she can check the installed version and compare it with 1.0.90:

```
claude --version
```